# Design note: two layers of credentials behind in-app AWS sign-in

When Claude Desktop on 3P authenticates to Amazon Bedrock with in-app AWS sign-in, it handles two kinds of secret, each with its own storage and renewal path.

## Layer one: IAM Identity Center tokens

The user's browser sign-in produces an access token and a refresh token. The app encrypts them with the secure storage of the operating system (DPAPI on Windows, Keychain on macOS) and closes the sign-in page.

Two events send the user back to the browser:

- **Expiry or revocation.** When the stored token expires or is revoked, the app shows **Sign in again**. Clicking that prompt reopens the AWS access portal.
- **A new start URL.** If an administrator deploys a different `inferenceBedrockSsoStartUrl`, the app has no stored token for the new URL, so the sign-in page appears on the next launch.

## Layer two: short-lived AWS credentials

Each task or Code session begins with an exchange. The app presents the stored token to IAM Identity Center and receives short-lived AWS credentials, scoped to the account and permission set in the configuration. It writes them to the session's AWS credentials files. The session locates them through the variables `AWS_SHARED_CREDENTIALS_FILE` and `AWS_PROFILE`, which means that the secret values themselves are never passed as environment variables.

Renewal at this layer is silent. Before each turn the app checks when the AWS credentials expire, and if they are close to expiring it trades the stored IAM Identity Center token for new ones.